**Q: I've built plenty of web apps, and my assumption is that showing several video streams in a browser with the Zoom Meeting SDK is just going to use a lot of CPU, no matter how clean my code is. Is that fair?**

That matches the guidance in the Zoom plugin from Anthropic's knowledge-work-plugins repository. Its Meeting SDK web performance reference states that browsers plus multi-video rendering are CPU-heavy, and it advises preferring realistic expectations for that reason. The same reference also names something within your control: avoid extra DOM or layout work around the meeting container, meaning the part of the page where the Zoom meeting is rendered. Both points appear under its list of general levers for web performance.